Someone working with Allium's blockchain data may need to know whether a chain is covered, how an API behaves, which product fits, what data is available, where it is stored among the tables, or what a column means. These are questions about Allium itself, and the Allium plugin for Claude directs them to the agent called `docs-expert`.